Yuki is hand-writing validation for a Model Context Protocol (MCP) server. A test client sent a message asking to be kept informed of changes, but it left out an identifier, and she has to decide whether the message is well formed.

The message is a `SubscriptionsListenRequest`, which a client sends in MCP 2026-07-28 to open a long-lived notification channel. It is a JSON-RPC request with four required fields:

```ts
interface SubscriptionsListenRequest {
  jsonrpc: "2.0";
  id: RequestId;
  method: "subscriptions/listen";
  params: SubscriptionsListenRequestParams;
}
```

`jsonrpc` must be `"2.0"`, `id` is a `RequestId` such as `"listen-1"`, and `method` is exactly `"subscriptions/listen"`. `params` is a `SubscriptionsListenRequestParams` object, which holds `_meta` and `notifications`. Since `id` is required, the test message does not match the schema. `params` is required too, although it is optional on a general `JSONRPCRequest`.